A front-end developer's staff portal shows the assistant's text, but the conversation stalls whenever the assistant tries to display a card or suggestion chips. In the Managed Agents merchant agent of the anthropics/commerce-agents repository, `agent.message` events are assistant text to render as chat, while `agent.custom_tool_use` is a presentation tool call that the portal itself executes.

For each call, the portal validates the payload against `merchant_agent/tools/presentation.py`. It then fills in metric values, alert records and the change diff by id from its own systems, with `merchant_agent/enrichment.py` as the reference join. It renders the result and replies with a `user.custom_tool_result`. A missing reply explains the stall: every call needs one, `present_suggestions` included, or the session waits.